A startup founder searched for his proposed product name and its close spellings, found nothing, and assumes the job is done. The `/ip-legal:clearance` trademark skill in Anthropic's claude-for-legal repository does not let Claude stop there. Before concluding, it requires an adjacent families sweep: Claude identifies 3–5 adjacent word families, meaning groups of substitute words a competitor in the category might pick, and asks the user to confirm the list or add to it. The skill's reason is that a clearance checking only exact and near-exact matches misses the marks a competitor adopted because the proposed one was taken. The list appears in the Similar Marks section under the heading "Adjacent families to sweep (please confirm or add):" and closes with "Confirm this list is complete for the category before I continue."